**Tagging search requests with a business unit**

At a holding company, one internal search endpoint serves several subsidiaries and picks the right index from a fixed request header. Amara, who configures Claude Desktop on 3P (third-party) for the retail arm, needs every search to carry that label.

The `headers` field fits this job. In a `managedMcpServers` entry with `server` set to `websearch` (the bundled web search connector), `headers` is an object of name → value pairs for static routing and tenant headers. The app sends them only to the server's own origin.

```json
{
  "name": "group-search",
  "server": "websearch",
  "provider": "custom",
  "customUrl": "https://search.example.com/query",
  "headers": { "X-Tenant": "retail" }
}
```

Credentials must not go in `headers`. If the endpoint later requires a token, Amara will supply it through the headers helper script set in `headersHelper`, which prints the auth header as a JSON object to stdout.